Tracing Claude API calls with OpenTelemetry in a Rust service depends on two things. Your application registers an OpenTelemetry tracer provider, which is where the spans go, and Anthropic's beta Rust SDK is built with its span support turned on. The SDK then emits one span per request. That support is an optional part of the `anthropic` crate, the Cargo feature `opentelemetry-0_33`:

```bash
cargo add anthropic --features opentelemetry-0_33
```